Trusted Devices is a beta feature that Anthropic announced on June 25, 2026 for Claude Code. It lets admins on Team and Enterprise plans require a verified device for Remote Control, the means by which members view or steer their local Claude Code sessions remotely. Team and Enterprise are the two account types listed for the feature, and the decision to require verification sits with the organization's admins.